Priya had just moved from engineering into her first product manager role at a logistics startup. Her week now held spec writing, roadmap reviews, executive check-ins and a folder of unread customer interviews, and she wanted one assistant setup that could cover all of it.

The Product Management plugin in Anthropic's knowledge-work-plugins GitHub repository is built around that spread of work. It covers the full PM workflow: writing feature specs, managing roadmaps, communicating with stakeholders, synthesizing user research, analyzing competitors, and tracking product metrics. The plugin is designed primarily for Cowork, Anthropic's agentic desktop application, but it also works in Claude Code. Priya can therefore use it in Cowork, where it is meant to live, or keep using Claude Code from her engineering days and reach the same plugin there.